**Code review: tool handling and cache diagnostics in a Claude API agent loop**

The pull request under review appends a tool to the `tools` array in the middle of a conversation. It also sends the `cache-diagnosis-2026-04-07` header on every Messages request, with no `diagnostics` object in the body.

*Comment 1: define the tool inline.* The Claude API has a beta for this case. Send the `inline-tools-2026-09-15` header and put a `tool_addition` block in a mid-conversation system message. The block carries the full definition in this shape:

```
tool: {"type": "tool_definition", "definition": {...}}
```

You can then leave `tools` alone, and the prompt cache isn't invalidated. The same mechanism handles a schema change or a move to a newer server tool version, and the header also permits adding and removing tools by reference.

*Comment 2: plan for the MCP tools.* When those arrive, add the MCP connector's `mcp-client-2026-09-15` beta header as well, so the inline definition can be an MCP toolset. Keep the `mcp_tool_listing` block from the response, which records the tools fetched from each server, and send it back to pin that list.

*Comment 3: the header alone stores no fingerprint.* Cache diagnostics left beta on the Claude API on September 23, 2026, so the header is harmless but unnecessary. The `diagnostics` object is the opt-in. Without it the API saves no fingerprint, and a later turn whose `previous_message_id` points at that request gets `previous_message_not_found`. Send `diagnostics` on all turns, starting with `"previous_message_id": null`.

*Comment 4: handle `null`.* `POST /v1/messages` now always returns a `diagnostics` field. As the code stands, it will be `null` each time, since the requests omit the object. Header-sending requests have behaved this way since September 18, 2026, and previously got no field at all in that case.